From roughly 20–30% to 80% is the jump in pull request success rate that Spotify's Niklas Gustavsson, citing numbers from memory, credited to one component in the early iterations of the company's coding agent. The component later became unnecessary, he told Boris Cherny, once the models (going back to Claude 3 or 4) and the agent harness caught up, so Spotify took it out. It was the LLM judge in Honk, a model used to verify that each change matched the intent.